**Q: New to this. We have no zero data retention agreement with Anthropic ourselves. Can our customers still apply for it through us?**

You need your own arrangement first. Before end customers can apply to Anthropic for zero data retention (ZDR) through a vendor on Claude Platform, the vendor's organization that serves those customers needs a Legacy ZDR arrangement. If yours has none, ask your Anthropic account team. You also need an admin who can accept the Platform Zero Data Retention terms in the Verification Portal, so find out who in your company can accept them and how to open the portal before you begin.